**Q: I've configured the `tui` setting in Claude Code. Won't fullscreen rendering stop me from going back to older turns with NVDA?**

Not in screen reader mode. When that opt-in mode is on (for example through `"axScreenReader": true` in your user settings file), Claude Code ignores the `tui` setting and prints scrolling text rather than using fullscreen rendering. Everything it prints stays in your terminal's scrollback, so you can re-read earlier turns with your screen reader's review commands or with the terminal's search.

Attached background sessions are the exception. Attaching with `claude attach` or from agent view enters the terminal's alternate screen, which has no native scrollback. To get out, press Left Arrow on an empty prompt, or Ctrl+Z if a dialog has focus.